**The price of rewriting a rule after launch**

Once a traditional ML moderation system is in place, altering it takes heavy labor and a lot of data. That cost matters for a product whose policies will shift as the product grows and customers' needs change. Teams expecting such revisions have a reason to moderate with Claude, which can take on amended or added policies without training data being extensively relabeled.